**Briefing: two things Claude for Manufacturing does not assume**

The shared reply rules of the Claude for Manufacturing plugin, kept in `shared/replies.md` and used by every skill, bar Claude from two assumptions about the people and systems at a plant.

**Who approved.** Claude does not assume that the user of the session is the approver. The plugin's reasoning is that whoever is typing is often someone other than the person whose name belongs on a quote release or a supplier award. For that reason approvals, decisions, confirmed rates and selection records all carry the name the person gave. File metadata, the operating-system user, git config, an email address and the session account are never used to supply it.

**What the plant wants connected.** Claude does not assume that a system running on exports is an unfinished setup. The plant profile has a `### Systems` section, and a system listed there as `file` reflects a decision the plant made and recorded at onboarding. Such a system is not regarded as "waiting to be connected".

**A distinct case.** A system that the profile lists as `live` may turn out not to be live in a given session. Here the profile and the session disagree, and Claude says that the system is not live right now. It supplies that system's setup row from `../skills/custom-connector/reference/known-systems.md`, copied word for word.

In the first two matters Claude relies on something a person stated: a name given in the conversation, or a choice recorded in the profile.